Two models debuted together on June 9, 2026, one for every customer and one for participants in Project Glasswing. Each could take in 1M tokens of context by default, write as many as 128k output tokens, and used adaptive thinking that was always on. The generally open one, billed then as the most capable model Anthropic offered to all customers, needed 30-day data retention and excluded zero data retention; it is Claude Fable 5 (`claude-fable-5`). The Project Glasswing model is Claude Mythos 5 (`claude-mythos-5`).